**I expected an Organization settings switch to turn off telemetry for the Claude Science desktop app. Where is it?**

There isn't one, either per member or per organization. Two device-level options each stop both product-usage telemetry and error reports to Anthropic. The first is a line at the top of config.toml, the per-member settings file, above the first line in square brackets; you can deploy it through MDM:

```toml
disable_telemetry = true
```

The second is the `DO_NOT_TRACK` environment variable, set for example to 1, where the app reads it at launch. The standalone app has closed (access ended December 16, 2026, or January 8, 2027 for Enterprise), and Claude Science is now in Claude.